The supplier-quote-request skill of Claude for Manufacturing notes that the same part number can carry different quality requirements depending on which customer's program it is built for. In its example, one customer flows down AS9100, the aerospace standard, plus a level-3 PPAP, the full automotive production-part approval package. Another customer takes the same part under ISO 9001, the general standard, with a certificate of conformance. The skill tells Claude to surface the variation and let the buyer decide, and never to merge the clause sets.